**`TaskGet` in the Python Agent SDK**

`TaskGet` reads a single task by its ID in the Claude Agent SDK for Python. When the ID is not found, `task` is `None`.

```python
# Input
{
    "taskId": str,  # ID of the task to read
}

# Output
{
    "task": {
        "id": str,
        "subject": str,
        "description": str,
        "status": Literal["pending", "in_progress", "completed"],
        "blocks": list[str],
        "blockedBy": list[str],
    } | None,
}
```

Claude Code v2.1.268 and later includes the tool by default only for Claude Opus 4.7, Claude Sonnet 4.6, Claude Haiku 4.5 and earlier models. On any other model, you have to opt in.